**One message in the code, several requests on the bill**

Suppose a long Claude API turn pauses twice and the Anthropic SDK continues it both times. The application receives a single response holding the output of all three requests, and the stream never replays what came before a pause. Billing counts differently: all three requests are charged. This is how the SDK's auto-resume helper, such as `BetaAutoResumeMiddleware` in Python, handles Resumable Messages, a beta feature.